**A workspace that can fetch libraries**

A developer is building a coding tutor whose agent tries out students' Python exercises. The agent has to download libraries, but she does not want it roaming the whole internet.

In Claude Managed Agents (beta), she creates a cloud environment, the configuration for the sandbox where the agent runs. With the Python SDK:

```python
environment = client.beta.environments.create(
    name="python-dev",
    config={
        "type": "cloud",
        "networking": {"type": "limited", "allow_package_managers": True},
    },
)

print(f"Environment ID: {environment.id}")
```

Combining `limited` networking with `allow_package_managers` opens the package registries and code hosts to the sandbox. Should the tutor later need another host, such as a course server, that host has to be added to `allowed_hosts`. The `name` should be unique and descriptive, so that `python-dev` is easy to distinguish from environments she creates for other courses.